Drafting responses, explaining procedures, and getting to relevant information are tasks that human support agents at Coinbase do with help from Claude, through the company's agent assist tool. In Anthropic's case study, Coinbase Senior Engineering Manager Varsha Mahadevan singled out one benefit of the tool, calling it highly efficient that time and effort are not spent refining customer responses in multiple languages.